Your operating system and tooling decide how you get the command-line tool that signs you in to the Claude API. A Linux or WSL user can run `curl -fsSL https://platform.claude.com/install/ant.sh | sh`. Someone on macOS can use that same script or Homebrew, with `brew install anthropics/tap/ant`. To build from source, have Go 1.26.11 or newer and run `go install github.com/anthropics/anthropic-cli/v2/cmd/ant@latest`. All three routes install the same tool, the `ant` CLI.